Deciding which storage and which key a workspace will use is part of the enablement step on two platforms, Claude Models on Google Cloud (Anthropic managed) and Claude Platform on AWS. An administrator preparing a workspace on either one makes both selections while turning the feature on for it. The feature being enabled is the beta offering Enterprise Frontier Safeguards (EFS).